Whether a project owns an eval decides how soon it should try other Claude models to save money. An eval (a scored test set for the application) can reveal the case where a stronger model at lower effort costs less, so a hillclimb loop may walk model and effort combinations near the start. With no eval, that case stays invisible. Such a team should finish caching, token hygiene, batching, budgets and effort before reaching the final lever, model selection, since the model limits how capable the application can be.